**How a schema mismatch can surface in OpenAI SDK responses from Claude**

When a model later than Claude 5.5 produces a response that fails to match the `response_format` schema, the OpenAI SDK compatibility layer can report it with a value that reads like a token limit problem. That value is `finish_reason: "length"`, the same one that signals truncated or missing JSON. Discard the output and resend with a larger `max_tokens` or `max_completion_tokens`. A repeat of the result is the cue to quit resending and verify that prompt and schema agree on keys and values.